**Signing in for a job on a cloud machine**

Chidi does her integration work on a cloud VM over SSH. She needs to call a protected MCP server from there, but the login has to happen in the browser on her laptop.

The MCP Inspector CLI handles this in two commands. They assume a web Inspector is running on the VM with a known `MCP_INSPECTOR_API_TOKEN`, and that the same value is exported in her shell. Otherwise the web client rejects the generated link.

```bash
mcp-inspector --cli --server-url https://api.example/mcp --print-handoff

mcp-inspector --cli --transport http --server-url https://api.example/mcp \
  --wait-for-auth 120 --method tools/list
```

The first command prints what she needs to complete OAuth in her browser, including a `deepLink` and a `portForwardCmd`. The second blocks until the token lands and then runs `tools/list` with it. After 120 seconds without a token it exits with code `3` (`auth_wait_timeout`).